**Our metadata checker flagged every single plugin as incomplete**

*We check Plugins API results for missing names and release notes. Today it opened a ticket for each plugin in our Claude Enterprise organization. Surely they can't all be empty?*

Check your organization's customer-managed encryption key before you act on those tickets. That key encrypts `display_name`, `description`, `manifest_version`, `release_notes`, and `components`. When it is unavailable, reads and lists normally still succeed, but those five fields come back as `null`, and that can happen on every plugin and version in the response. A `null` in that state tells you nothing about what the authors declared. Have the checker treat "all five are `null` everywhere" as a possible key outage, and run it again once the key is restored.